Claude apps gateway sign-in is a single sign-on (SSO) step in a browser, and a developer has to approve it. This affects automation that uses Claude Code: CI pipelines should be pointed directly at the upstream provider, not at the gateway. If Amazon Bedrock is the upstream behind the gateway, for example, the pipeline should connect to Amazon Bedrock.